**Q: If I ask Claude to set up the Slack × Claude Managed Agents quickstart, how is it supposed to get the SDK field names right?**

The quickstart's CLAUDE.md project file covers this. When a user asks to set up the bridge, get it working or debug it, the file tells Claude to invoke the `/claude-api` skill first and treat it as the source of truth for any SDK call it writes or edits. The instruction is blunt: "Don't guess field names." That skill loads the full Managed Agents API reference: agents, sessions, environments, events, webhooks, outcomes, multiagent, vaults and memory stores. Exact shapes are to be pulled from the skill's `shared/managed-agents-*.md` docs.